**Confirming `bash` calls under async tools**

A `bash` call that needs confirmation waits for the client's `user.tool_confirmation` event. In a Claude Managed Agents (beta) session with async tools, where the agent carries on while calls are open, that wait doesn't freeze the shell. A call waiting on you doesn't stop the agent's other work, so the shell's state can change between the moment the call appears and the moment you send your decision.